Years of habit left Bertrand with hooks configured in his Claude Code settings files. Now that he writes mods, he would like to react to the same moments, such as Claude finishing a reply, from his mod's code.

Claude Code exposes those settings hook events to mods under a prefix. Adding `classic.` to the event's name is all it takes, so `Stop` becomes `classic.Stop`:

```javascript
on('classic.Stop', async ($, e, next) => {
  $.ui.log('Claude finished responding')
  return next(e)
})
```

Returning `next(e)` hands the event on, so the `Stop` hooks in his settings files still run.

Bertrand's account type matters. On a Team or Enterprise login, or on a managed machine, the built-in guard skips `classic.` hooks in a mod he installs by default.